**Anatomy of a citation-checking rubric**

In Claude Managed Agents (beta), an Outcome pairs a writer agent with a grader agent, and the rubric is the text that tells the grader how to inspect the writer's artifact. The Claude Cookbook example, a brief on US public DC fast-charging economics, divides its rubric into three parts: a coverage checklist, a citation check and an output format.

The coverage checklist lists seven topics and gives each a concrete bar. Demand charges, for instance, need a $/kW figure or a percentage of operating cost.

The citation check applies to every `[n]` entry in the brief's Sources section and asks three questions.

| Check | Pass | Fail |
|---|---|---|
| Does `web_fetch` return the readable page directly? | LIVE | DEAD |
| Does the exact quoted string appear on that page? | QUOTE_MATCH | NOT_FOUND |
| Does the passage back the claim it is cited for? | SUPPORTS_CLAIM | UNSUPPORTED |

DEAD covers 404s, parked pages, login walls, paywalls, bot blocks or 403 responses, and JavaScript-only pages. The grader may not corroborate a source through mirrors, reposts or search snippets; the cited URL itself must fetch. For string matching, curly and straight quotes count as equivalent. A quote that matches exactly can still be UNSUPPORTED if it is tangential, contradicts the claim or merely states a general fact.

The output format fixes how results are reported. The first line reads "Coverage N/7. Citations M/K verified." Failed coverage items follow, one bullet each, and failed citations come last in the pattern "[n] domain - REASON. <what's wrong and what to do>". Each bullet is limited to one sentence.